**Hooks and skills in Claude Code**

A hook in Claude Code runs a shell command, an HTTP request, an MCP tool call, an LLM prompt, or a subagent when a lifecycle event occurs, such as `PostToolUse` or `SessionStart`. It fires on its event without Claude deciding whether to run it. A skill is different in kind: it is a set of instructions that Claude reads and follows. You trigger one by typing `/<name>`, or Claude loads it after matching the skill's description to your task. Because Claude interprets those instructions, the outcome of a skill can vary.